# Troubleshooting: `ant` is using the wrong credentials or platform

These entries cover the Anthropic CLI (`ant`) and the releases that introduced each behavior.

**The Bedrock region is set, but requests don't reach Amazon Bedrock.**
When version 2.15.0 (2026-12-01) introduced `--bedrock-region` (`ANTHROPIC_BEDROCK_REGION`), it ranked these settings above it:

- `ANTHROPIC_API_KEY`
- an auth token
- a profile named with `--profile`
- federation
- Google Cloud, AWS and Foundry settings

Run `ant auth status` to see which is in use, then clear the one that outranks the region. Foundry means Microsoft Foundry, which the CLI began supporting in 2.6.0 (2026-11-04), the release that also added an `ids` filter to list workspaces.

**An `ant beta:bedrock:*` command is run with no region.**
The commands in that group, as introduced in 2.15.0, require one. Supply it through the flag or the environment variable.

**`ant messages create` goes to Amazon Bedrock unexpectedly.**
This is the behavior 2.15.0 defined: with the region in use, that command goes to Amazon Bedrock too. Look for an `ANTHROPIC_BEDROCK_REGION` value left in the shell.

**Bedrock requests go to an unfamiliar URL.**
Check for `--bedrock-base-url` or `ANTHROPIC_BEDROCK_BASE_URL`, which send requests to another URL.

**A profile is being ignored.**
`ANTHROPIC_API_KEY` or `ANTHROPIC_AUTH_TOKEN` can override a profile, and the CLI prints a note on stderr when that happens. Version 1.43.0 (2026-10-19) changed the note to name the variable, the profile and the fix. If a script discards stderr, run the command by hand and read the note.